**EFS data controls API: per-customer storage settings**

Anthropic's data controls API is a beta API that records an encryption key and a Cloud Storage bucket on one end customer's user profile. It serves platforms, meaning companies that offer Claude to their own customers, running Enterprise Frontier Safeguards (EFS, also beta) on Claude Models on Google Cloud (Google managed). Once set, that end customer holds the key and bucket instead of relying on the platform's. The platform makes the calls, and it should ask its Anthropic account team for the full steps before making any of them.